Scanning, listing and updating each have their own tools in a Claude marketplace plugin for website privacy compliance. Grouped by those three purposes, the tool names are:

```
Scan:    start_scan, get_scan
List:    list_sites, list_pcp_services, list_site_pcp_services
Update:  update_cookie_solution
```

These six tools are part of the iubenda plugin for Claude, titled "iubenda: Privacy policy & cookie banner", whose cookie scanner finds the trackers and third-party services on a live site.